Four hours is the typical wait, and 24 hours the possible wait, between a Claude Enterprise user consuming tokens and that usage being reported. Arrival does not freeze the number. A figure copied into a month-end spreadsheet can be revised afterward, and no set date closes the month. This is the freshness model of the cost and usage endpoints in the Claude Enterprise Analytics API.